**We run long conversations on several Claude models. Does all of Claude's reasoning from previous turns stay in the context on every one of them?**

There's no single rule: which earlier thinking blocks are kept depends on the Claude model. Thinking blocks are the parts of a Claude API response that carry Claude's reasoning. Look up each model you use under "Blocks kept by model" in the Thinking context and caching reference: https://platform.claude.com/docs/en/build-with-claude/thinking/reference/context-and-caching.

The answer changes your bill. A block that stays in the context is charged as input tokens, counted at the length of the full thinking and not of its summary. A block that the API strips or drops isn't billed.